**Q: Prompt hook vs. agent hook in Claude Code. How do I pick?**

Ask where the evidence for the decision lives. If the input data that Claude Code passes to the hook is enough to decide on its own, use a prompt hook (`type: "prompt"`), which sends your prompt and that data to a Claude model in one call.

If the decision depends on the actual state of the codebase, use an agent hook (`type: "agent"`). Confirming that unit tests pass is a typical case, since the tests have to be run and the results checked. An agent hook spawns a subagent that can inspect files and run commands. Agent hooks are experimental and may change, and command hooks are preferred for production workflows.